**We just switched a Slack channel from public to private. What happens to everything Claude Tag remembered from it?**

That depends on where each item was saved. Channel notes, which hold what applies to that one channel, stay with the channel when it switches between public and private, and Claude keeps reading and adding to them there.

Workspace notes are different. Anything Claude saved from the channel to the workspace notes while it was public stays in the workspace notes, which Claude reads in every channel in the workspace. If those entries shouldn't stay shared, ask an Owner to delete them from the workspace's memory files in Claude Tag admin settings (claude.ai/admin-settings/claude-tag). The private-channel limits also take effect only after Claude receives and processes the change from Slack.